"A Texas teacher's plan should not contain CCSS codes in prominent positions." When a Common Core (CCSS) standard has to stand in as the prerequisite for a TEKS standard, the plan's Differentiation Overview uses wording such as "Below-tier scaffolds build from prior understanding of [concept description], the prerequisite for [grade-level concept]." The Common Core code is relocated to one footnote at the foot of the plan. Claude receives this guidance as the output rule for non-CCSS frameworks in Anthropic's `k12-lesson-differentiation` math reference.